**Q: My Claude Code plugin's manifest keeps getting rejected and I'm not sure where to start looking. What are the usual mistakes?**

The plugin-dev manifest reference lists four common `plugin.json` validation errors, each with a fix.

| Error | Wrong | Fixed |
|---|---|---|
| Name contains spaces | `"name": "My Plugin"` | `"name": "my-plugin"` |
| Absolute path | `"commands": "/Users/name/commands"` | `"commands": "./commands"` |
| Missing `./` prefix | `"hooks": "hooks/hooks.json"` | `"hooks": "./hooks/hooks.json"` |
| Not semantic versioning | `"version": "1.0"` | `"version": "1.0.0"` |

The name has to be kebab-case, meaning lowercase words joined by hyphens. Paths have to be relative and begin with `./`. A version needs all three parts of MAJOR.MINOR.PATCH.